The Clio plugin lets Claude users work with their firm's records in Clio Manage. They can check a matter's status, parties and deadlines, find documents and notes, review tasks and the calendar, and log time. Vincent, Clio's legal AI agent, asks before it creates or changes a record, and Claude puts that request to the user.